**Q: Running the Zoom Video SDK headless on Linux. Does the virtual speaker only deliver a mix, with no way to tell which user is talking?**

It delivers more than the mix. `IZoomVideoSDKVirtualAudioSpeaker`, the virtual speaker for headless use, has three callbacks in the Linux API reference of the Zoom plugin for Claude (`anthropics/knowledge-work-plugins`). Each receives an `AudioRawData*`, the SDK's PCM audio handler. `onVirtualSpeakerMixedAudioReceived` and `onVirtualSpeakerSharedAudioReceived` pass only that audio. `onVirtualSpeakerOneWayAudioReceived` also passes an `IZoomVideoSDKUser*`, so one-way audio arrives with its user object.

```cpp
class IZoomVideoSDKVirtualAudioSpeaker {
public:
    virtual void onVirtualSpeakerMixedAudioReceived(AudioRawData* data_) = 0;
    virtual void onVirtualSpeakerOneWayAudioReceived(AudioRawData* data_,
                                                    IZoomVideoSDKUser* pUser) = 0;
    virtual void onVirtualSpeakerSharedAudioReceived(AudioRawData* data_) = 0;
};
```